Mei runs a small bakery and uses Claude on the Free plan. In a chat, Claude made her a recipe-scaling calculator. She has been sending screenshots of it to her sister, and each time she needs it herself she scrolls through old conversations to find it.

Publishing solves both problems. The calculator is a legacy artifact, meaning one made in a chat, and on Free, Pro, Max, and Ultra plans these have a "Publish" button. Mei opens the artifact, clicks "Publish," then copies the public link and sends it. Publishing also adds the artifact to Artifacts or her library at claude.ai/artifacts, so she can find it outside the original chat. One caution: if she later unpublishes it, she can't publish that artifact again.